**We're piping Claude Code telemetry to our collector, but the prompts are all redacted. How do I see what was actually typed?**

That redaction is the default. Claude Code keeps user prompt text out of its OpenTelemetry traces and logs until you set `OTEL_LOG_USER_PROMPTS` to `1`:

```bash
export OTEL_LOG_USER_PROMPTS=1
claude
```

Where you set it matters. The variable takes effect from your shell, your user settings (the `env` block of `~/.claude/settings.json`), or managed settings. If it appears in project or local settings, Claude Code ignores it, with one exception: off values are honored there. So if you added `"OTEL_LOG_USER_PROMPTS": "1"` to a project's settings and saw no change, move it to one of the three supported places.